**Why a removed session still shows up in backups and memory stores**

An older database backup still holds the session. So do the logs and traces that were exported, and the agent's notes in a memory store are intact. The server's per-reply records of model calls are present too, for a default period of 45 days, and a Kubernetes deployment may still have the session's `/workspace` volume. In self-hosted Claude Managed Agents this is the expected result, because none of these are reached by the API's session delete.